A stdio server is a Model Context Protocol (MCP) server that a Claude Code plugin runs locally as a child process. Claude Code spawns and manages the process and communicates with it via stdin/stdout, and the process terminates when Claude Code exits. The plugin-dev mcp-integration skill says stdio is best for local tools and custom servers. The use cases it lists are file system access, local database connections, custom MCP servers and NPM-packaged MCP servers.